After a reorganization, Hana spends an afternoon swapping out the people who administer her agency's Claude for Government tenant. Partway through, a change doesn't go through, and a colleague writes to ask why he keeps getting emails about her edits.

Both effects come from release 2026.11.19.1 of Claude for Government. It added limits on how often tenant administrators can be added or removed. Past a limit nothing changes, and the tenant portal's **Admins** page says when to try again. Hana should read that message, wait, and then repeat the change, since the refused one wasn't applied.

The release also added an email that tells a tenant's administrators when one of them adds or removes a tenant administrator, which explains the messages her colleague received.